**Q: I have an API key from a previous Console login, yet Claude Code setup treats me as signed out. There's a `forceLoginMethod` entry in a settings file. Related?**

It is related if the value is `"claudeai"`. The `forceLoginMethod` setting in a Claude Code settings file requires a particular kind of login, and a sign-in of another kind is not accepted as an existing one:

- With `"claudeai"`, an API key from an earlier Claude Console login doesn't count.
- With `"console"`, a claude.ai account doesn't count.

When your existing sign-in doesn't match, first-launch setup shows the login prompt instead of skipping it. Log in with the kind of account the setting names, which for `"claudeai"` is a claude.ai account.